**Q: A coworker sent me a GitHub link to a Claude Code plugin. Can I install it straight from the address?**

Yes, if you work in the terminal and your version has the feature. Claude Code 2.1.337 (December 4, 2026) added `/plugin install <git address>` in the terminal. You type or paste the address after the command, and the plugin is installed and usable right away. Three address forms were accepted: a `git@` address, an `https://` address, and the short `owner/repo` form.

```
/plugin install owner/repo
```

Replace `owner/repo` with the repository's actual owner and name, or paste the `git@` or `https://` address instead. Run `claude --version` to see which version of Claude Code you have installed.